Suppose a group's access to an organization-owned plugin changed overnight and an admin of the Claude Enterprise organization wants to know who did it. Reading the plugin through the Plugins API shows the same `updated_at` as before, since installation-setting changes leave it alone. Reading the setting shows the new value but no actor field. The change is logged on the Activity Feed, and the actor appears on its `plugin_installation_preference_updated` event.